The retry limit for failed uploads in the Claude Platform Plugins API is a number that you choose yourself. When you resend Create a plugin or Create a version after checking what was stored, wait with backoff between uploads. Once you reach your limit, stop sending and contact support, quoting the `request_id`.